`client.beta.vaults.create(...)` is the SDK call that begins vault setup in Claude Managed Agents (beta). It creates the vault, a credential store managed by Anthropic. Next, `client.beta.vaults.credentials.create(...)` adds credentials: MCP credentials are keyed by MCP server URL, and environment-variable credentials by `secret_name`. When you create the session, reference the vault:

```json
{ "vault_ids": ["vlt_..."] }
```

From then on, Anthropic auto-refreshes OAuth tokens before they expire and substitutes secrets at runtime.